**Product, Process, Performance in Teaching AI Fluency: what does each one mean?**

These are three lenses that Claude Academy's Teaching AI Fluency course uses within the Description-Discernment loop, its name for the moment-to-moment craft of collaborating with AI through sustained conversation. Product is what you are creating. Process is how you are approaching the work. Performance is how you and the AI are interacting. The three terms do not name separate activities. All three look at one and the same collaborative process from different angles, so any single student conversation with an AI can be examined for its Product, its Process, and its Performance.